Send a follow-up message to a session whose sandbox stopped while it was idle, and the new sandbox sees the files that the previous one left. Self-hosted Claude Managed Agents works this way on Kubernetes and Docker Compose. The storage is not permanent: on Kubernetes it is kept until the session ends or exceeds an idle limit of your choosing. What provides this continuity is the session's own `/workspace` volume.